A sailing-forecast service has a TypeScript backend and a Python batch job, and its maintainer refuses to add a validation library to either. He has been hand-writing the call-tool-and-reply cycle because he assumed the automatic version would force Zod and Pydantic on him.

That assumption is wrong for the Claude API SDK tool runner (beta), which calls the API, executes tools and feeds results back until Claude stops calling them. Both `betaTool()` in TypeScript and `@beta_tool` in Python accept raw JSON Schema, such as this input schema:

```json
{
  "type": "object",
  "properties": {
    "location": {
      "type": "string",
      "description": "City and state, e.g., San Francisco, CA"
    }
  },
  "required": ["location"]
}
```

The other SDKs with a runner (Java, Go, Ruby, PHP and C#) use plain structs, maps or classes. Rust has no runner and uses the manual loop.